The matching script is a tool that a platform gets from its Anthropic account team to compare a customer with Anthropic's eligibility list for Enterprise Frontier Safeguards (EFS). It runs on the platform's own systems. Using it is optional: the platform can instead take the rules from the script's instructions and apply them with its own tools. Either way, the check sends Anthropic neither the platform's customer list nor the name of any customer.